The `/ip-legal:invention-intake` skill, part of the ip-legal plugin in Anthropic's claude-for-legal GitHub repository, runs an invention disclosure through a series of first-pass screens. Screen 3 covers subject-matter eligibility under § 101 and asks one question: is the invention an abstract idea, a law of nature or a natural phenomenon? The skill describes this screen as the hardest one, the most litigated, and the one most likely to require a specialist read.